**`model_access` shows `enabled: false` for a model, so I told my manager no member can possibly use it. Was I wrong?**

You may have been. The `model_access` setting in the Compliance API's `GET /v1/compliance/organizations/{organization_id}/settings` response is the organization-wide setting per model, and it is only one input. A member's actual access also depends on their custom roles, on offers the organization redeemed, and on efficient mode and the model router in unified Chat and Cowork.

Members who have the model router turned on can use some models in Chat and Cowork at any effort level, even when `model_access` turns those models off or caps their effort. Similar exceptions can exist in other products and features.